"Do you guys do repairs?" is the entire message that arrives at Hank's fencing company. It names no address, no date and no type of fence. His instinct is to send back his intake form.

The speed-to-lead skill in Anthropic's Small Business plugin puts such a message in the Unclear bucket, which is for inquiries without enough information to sort. It tells Claude to reply with one question: the single question that resolves the sort, the one whose answer changes the outcome. The skill is explicit about what to avoid: "Not a form, not four questions." The most common resolving questions are what service, where, and when. If Hank repairs every kind of fence but works only within a set area, location is what decides the matter, so the reply asks where the fence is.